A repository shared among several developers has no need to contain a Claude API key. The suggested setup for the Anthropic Python SDK puts the key in a `.env` file and uses python-dotenv:

```
ANTHROPIC_API_KEY="my-anthropic-api-key"
```

The client code can then skip the key entirely, as in `client = Anthropic()`. This works because the constructor's `api_key` argument falls back to `os.environ.get("ANTHROPIC_API_KEY")` when omitted.